**Getting a fresh catalog before a Claude Code plugin install**

You may have auto-update off for a marketplace, or `DISABLE_AUTOUPDATER` set, and still want an install to see the newest catalog. Neither setting affects the pre-install refresh, which Claude Code performs when you include the marketplace in the plugin name, as `name@marketplace`, with `/plugin install` or `claude plugin install`. A few conditions skip it, including setting `CLAUDE_CODE_DISABLE_NONESSENTIAL_TRAFFIC`. A failed refresh doesn't stop the install: the cached catalog is used, and the shell command reports `marketplace not refreshed`.